The source for `instructions` in the Claude Tag API is a list, unlike the source of any other setting. It appears in `sources`, the field that names where values come from, and it includes every level that contributes instruction text, broadest first. When no level contributes, the list is empty. In a read of stored values, it can name only the channel or workspace being read. The Claude Tag API is in beta and open only to Claude Enterprise organizations.